# Comparing the Two Groups of Read AI Tools for Claude

The Claude marketplace listing for Read AI, an AI meeting notetaker and meeting intelligence platform, names 15 tools. Read AI brings meeting notes, transcripts, summaries and action items directly into Claude, and its tools can be sorted by name into a meeting-related group of six and a folder group of nine.

| Meeting-related tools (6) | Folder tools (9) |
|---|---|
| `get_meeting_by_id` | `get_folder` |
| `list_meetings` | `list_folders` |
| `create_meeting_agent` | `list_folder_items` |
| `search_meeting_agent` | `create_folder` |
| `share_meeting_report` | `update_folder` |
| `open_microphone_recorder` | `delete_folder` |
| | `share_folder` |
| | `add_folder_items` |
| | `remove_folder_items` |

Several verbs occur on both sides. Each group has a tool that begins with "get", at least one that begins with "list", one that begins with "create" and one that begins with "share". For example, `share_meeting_report` sits among the meeting tools, and `share_folder` sits among the folder tools.

Other verbs belong to one group only. The words "update", "delete", "add" and "remove" start the names of folder tools alone. The words "search" and "open" each start a single name in the meeting-related group, `search_meeting_agent` and `open_microphone_recorder`.

Within the folder group, three names end in `folder_items`: `list_folder_items`, `add_folder_items` and `remove_folder_items`. The remaining six refer to folders themselves. In the meeting-related group, two names refer to a meeting agent.

All 15 tools appear on the marketplace listing titled "Read AI – AI Meeting Notes, Transcripts & Summaries".